`patch_artifacts.py`, the script that renders fix products in the Claude Security plugin for Claude Code, clears out stale files on every run. It removes any `F<n>.patch` or `F<n>.md` that an earlier run left in the `patches/` folder and that it did not write this time. As a result the folder always matches its index, and a finding that is now declined never keeps an unlisted patch from before. Other files in the folder are never touched.